The `!` form of `ant models list` is how an `ant` CLI sign-in gets renewed inside Claude Code. The user, not Claude Code, types it at the prompt:

```
! ant models list
```

If that command fails, the user follows with `! ant auth login`. The reason for handing the job to the user is the Bash sandbox: while it is on, a run started by Claude Code can't save the new token, and the user may then need to sign in again. The need arises with the `anthropic` Ruby gem through at least 2.22.0, which never renews the sign-in.